**Q: If my MCP config references an environment variable I forgot to set, Claude Code refuses to load the server, doesn't it?**

No, the server still loads. When a `${VAR}` reference names a variable that isn't set and has no `:-default`, Claude Code leaves the `${VAR}` text unexpanded and shows a warning that names the variable in `claude mcp list` output and in `/mcp`.

Clear the warning by setting the variable or by adding a fallback value in this form:

```
${VAR:-default}
```

One exception means a missing warning proves little for remote servers. In a remote server's `url` and `headers`, some credential variables read as empty instead, and Claude Code shows no warning for them.